The cease-desist skill in Anthropic's claude-for-legal ip-legal plugin marks its triage memo "CONFIDENTIAL — NOT PRIVILEGED" when a registered patent agent is working on a non-patent matter. That category includes trademark, copyright, open source, trade secret, contract and anything else outside USPTO practice. The skill's reason is that a patent agent's privilege is limited to patent prosecution before the USPTO. The memo is to be brought to counsel, who marks it, and is not to be forwarded as a privileged document.